**What does ``a `tool_result` for a call made by a program`` refer to? My backend is a program, and it answers every call.**

The "program" is code that Claude wrote, not your backend. With programmatic tool calling, Claude's code can call your tools, and a call made that way can't be async. The Messages API returns this 400 when you answer such a call with `status: "running"`; a final result has to go in its place.

For a slow tool, prevent the error by having Claude call the tool directly, because a direct call can be async. Either omit `allowed_callers` from the tool's definition or set this field:

```json
"allowed_callers": ["direct"]
```